**Q: Troubleshooting Claude Desktop SSH, I ran ssh with `-v -S none` and one fingerprint doesn't match the machine. What do I do with the saved key?**

Don't connect again, and remove the saved key. Do the same if you can't check a fingerprint at all.

In the output, look under `Host '<name>' is known` for the line `Found key in <file>:<line>`. It names the file that contains the key. Then run this command with that name and file:

```bash
ssh-keygen -R "<name>" -f <file>
```

If your host keys live in more than one file, remove the key from each of them. When you can't change one of the files, tell whoever manages your computer.